**Q: WebSocket is the real-time option, so I figure it has the lowest latency of the MCP server types in Claude Code plugins. Is that right?**

It comes second. The plugin-dev toolkit's comparison of MCP (Model Context Protocol) server types rates stdio (standard input/output, a local child process) as lowest latency. WebSocket is rated low, and both SSE (server-sent events) and HTTP are rated medium.

Setup effort is rated separately: stdio and HTTP are easy, while SSE and WebSocket are medium. By these ratings, stdio combines the lowest latency with easy setup, and WebSocket offers low latency at medium setup effort.